**I figured a server timeout always shows up as an error, so I only catch exceptions. Does that still hold with Resumable Messages?**

Not always. On a streaming Messages API request that enables Resumable Messages, which is in beta, a stream that reaches the server timeout ends with a stop reason. If the `message_delta` event has a resumption token, you can resume the stream. Code that only catches exceptions would miss that path. Keep your error handling too, because there are cases where the server timeout ends in a `timeout_error` instead of a stop reason. A complete handler therefore covers both outcomes: a stop reason, followed by a check of `message_delta` for a token, and a `timeout_error`.